**I've built a couple of Claude Code plugins and assumed plugin-dev's agent tooling only checks file structure. Nothing for triggering, right?**

That belief covers only half of it. The agent-development skill in the plugin-dev toolkit (anthropics/claude-plugins-official on GitHub) lists two utility scripts in its `scripts/` directory, and they address different questions. `validate-agent.sh` validates the structure of an agent file, the Markdown document with YAML frontmatter that defines an agent. `test-agent-trigger.sh` tests whether an agent triggers correctly, triggering being Claude's decision to dispatch the agent based on the conditions written in its `description` field. So the skill names one development tool for the file's shape and a separate one for its triggering behavior.